No redirect and no notification follow when an end customer finishes linking a user profile, the Claude Platform record that identifies their traffic, to their Anthropic organization. A developer who hands out an enrollment link should not wait for Anthropic to report that linking happened, and should not expect the customer to land back in the product automatically. What the developer should do is add an instruction in the product's interface asking the customer to return after finishing in Anthropic's Verification Portal.